# Onboarding Memo: What You Don't Have to Build for Agent Memory

Welcome to the team. Our agents run on Claude Managed Agents and use memory stores (public beta), which are workspace-scoped collections of small text files that outlive any single session. New engineers often begin writing plumbing that the platform already supplies, so this memo separates the two jobs.

**Supplied by the platform**

- *File access.* Every attached store shows up in the session container as a directory, `/mnt/memory/<store-name>/`. The agent uses `bash`, `read`, `write`, `edit`, `glob` and `grep` on it. Managed Agents ships no dedicated memory tools.
- *An announcement.* The system prompt automatically gains a short description of each mount: its name, path, `instructions` and access level. You don't need to tell the agent that the store exists.
- *Saving.* Under `access: "read_write"`, which is the default, the agent may create, edit and delete files in the mount. Those writes go back to the store and produce memory versions (immutable snapshots), exactly as a host-side `memories.update` call would. On self-hosted sandboxes, other sessions see the change only after a sync.

**Left to us**

- *Attaching on time.* A store is listed in the `resources[]` array of `sessions.create`, beside any `file` or `github_repository` resources. Creation is the only opportunity, because `sessions.resources.add()` does not accept `memory_store`.
- *Per-session guidance.* The optional `instructions` field on the resource holds up to 4,096 characters of direction for that one session, for example "Check before starting any task." It adds to the store's own `name` and `description`.

One rule has no exceptions here: credentials, API keys and tokens stay out of memory stores, since memories are returned verbatim to later sessions that mount the store.